**Q:** There seem to be two `Model` fields when using the advisor tool from Go, and I keep mixing them up. Could I see a request with both filled in?

**A:** The outer `Model` in `anthropic.BetaMessageNewParams` names the executor, the request's top-level model. The `Model` inside `anthropic.BetaAdvisorTool20260301Param` names the advisor. This Go SDK request to the Claude API uses `claude-sonnet-5-6` as executor and `claude-opus-5-6` as advisor:

```go
response, err := client.Beta.Messages.New(ctx, anthropic.BetaMessageNewParams{
    Model:     "claude-sonnet-5-6", // executor
    MaxTokens: 4096,
    Tools: []anthropic.BetaToolUnionParam{
        {OfAdvisorTool20260301: &anthropic.BetaAdvisorTool20260301Param{
            Model: "claude-opus-5-6", // advisor
        }},
    },
    Messages: []anthropic.BetaMessageParam{ /* ... */ },
    Betas:    []anthropic.AnthropicBeta{anthropic.AnthropicBetaAdvisorTool2026_03_01},
})
```

The advisor tool is in beta, hence the `Betas` entry. It is server-side, so you send no `tool_result` for it. The advisor must be greater than or equal to the executor; an invalid pair returns 400.